Endpoint-level detail comes second in the order recommended for Zoom REST API work within the Zoom plugin for Claude (in Anthropic's knowledge-work-plugins repository). The preferred starting point is one of `plan-zoom-product`, `plan-zoom-integration` or `debug-zoom`. After one of those, the work moves to the background reference that covers deterministic server-side Zoom automation and resource management. That reference skill, which states this ordering itself, is `build-zoom-rest-api-app`.